**Claude Duet picks its own apps and format, but I know exactly what I want. How do I steer it?**

Add a line to your message. Claude Duet (research preview) works out which apps to use on its own, but when you have something specific in mind you can direct it in three ways.

To say where to look and which apps to use, write something like "Use last month's report in my Drive as the template." To set the kind of result, try "Turn what you find into a one-page summary I can forward to my team." To make the work recur, add "Do this every Friday afternoon."

Take care with schedules: Claude Duet won't always ask for approval before important actions when it runs a task you've scheduled.